**Q: I assumed J.Crew's engineers built the first version of Style Advisor and the product people just wrote the requirements. Is that how it went?**

Not quite. The working prototype of Style Advisor, J.Crew's AI stylist for shopping by complete outfit, came from J.Crew's product team. That team built it with Claude Opus 5.5 in Claude Code, after first using Claude Fable 5.1 to plan how the stylist should reason. J.Crew's engineers then took the product team's prototype to production. So the division of labor was planning and prototyping by the product team, followed by the move to production by engineering. Style Advisor launched on JCrew.com on November 12, 2026.